The treasurer of an investment club cares mostly about whether a telecom holding will keep paying shareholders, and he wonders what he will be asked before any analysis starts. With the `/research-equity` command from the partner-built LSEG Financial Analytics Plugin, kept in Anthropic's financial-services GitHub repository, Claude is told to begin by gathering input from the user.

The command asks for three things. The first is a ticker symbol, which is required and goes in IBES ticker format, such as AAPL, MSFT or VOD. The second is a forward period of interest, which is optional and defaults to the next 2 fiscal years. The third is any specific focus area, such as earnings, revenue or dividends. The treasurer could give VOD, leave the period at its default, and name dividends as his focus.